**Q: A `5xx` came back while creating a Claude Tag Bundle. Doesn't a server error mean nothing got created, so I can resend right away?**

Don't assume so. After a `5xx` error or a timeout on a create request, wait briefly and list your Bundles to see whether the one you wanted is there. Resend only after that check.

The caution is needed because repeating a request to create a Bundle produces a second Bundle, and you can't guard against it with an `Idempotency-Key`, which no Claude Tag API endpoint takes. Bundle creation is the only change with this hazard, and every other change is safe to repeat. The Claude Tag API is in beta and is offered to Claude Enterprise organizations only.